Saving a raw Zoom Video SDK frame means writing its Y buffer, then U, then V, to a binary file, with `ySize = width * height` bytes for Y and `uvSize = ySize / 4` for each of the others. The dimensions come from `GetStreamWidth()` and `GetStreamHeight()` on every frame and are compared with stored values to catch resolution changes:

```cpp
if (width != m_width || height != m_height) {
    std::cout << "Resolution: " << width << "x" << height << std::endl;
    m_width = width;
    m_height = height;
}
```

After a null check and under a `std::mutex` lock, the Zoom plugin's `RawVideoCapture` class does this work in `onRawDataFrameReceived`, using a file opened with `std::ios::binary`.